**Gaps in the remote session list for new-experience projects**

`GET /v1/compliance/apps/sessions/remote` in the Claude Compliance API returns Claude Enterprise sessions from the new projects experience, but it is not always complete. Sessions that started before November 13, 2026 can be missing whether or not you pass the `project_ids[]` filter. An unfiltered list omits two more groups: sessions that started before the Compliance API covered these projects for your organization, which the filter lists, and runs of the project's Claude Code scheduled tasks that have a session of their own.